**Restricting Claude's abilities in tasks**

With Unified Claude, the combined chat-and-task tab in Claude Desktop on third-party platforms (3P), each message sent from the home screen starts a task, which gives Claude more tools than a chat does. An administrator who wants Claude to do less in those tasks can't rely on `coworkTabEnabled`, because the app ignores that key while Unified Claude is on. The controls that do work are settings such as `disabledBuiltinTools`, `builtinToolPolicy`, `allowedWorkspaceFolders`, and `scheduledTasksEnabled`, which still apply under Unified Claude.